The console told Amara, a support operations manager, that her company's new endpoint passed its test, yet Claude in the support channel does not use it. She wonders what is missing.

Passing the Claude Tag connection check only registers a gateway. Claude uses it once two more things are done. First, the gateway goes into an Access bundle attached to the scope of the channels that should use it. Second, that scope's custom instructions name the gateway's address, so Claude knows it exists. The README of the Claude Tag gateway sample (anthropics/claude-tag-wif-gateway-sample) gives this example instruction, with a placeholder address:

```
Internal APIs are behind https://gateway.example.com. Call GET /list-services there to see what is available.
```

Amara replaces `https://gateway.example.com` with her own gateway's address and adds the line to the custom instructions of the scope covering her support channel.